The `diligence-issue-extraction` skill, part of the corporate-legal plugin in Anthropic's claude-for-legal GitHub repository, reads a deal's virtual data room and writes up the issues it finds. When the legal team's house severity scheme is red/yellow/green, the skill reserves Red (🔴) for findings that affect the deal's value or structure. It gives three examples of Red findings: a change of control that requires a major customer's consent, material litigation that was not disclosed, and a gap in IP ownership.